A choir director, Mateo, holds rehearsals on Zoom, and his nephew is building a page that shows who has arrived. The nephew needs the names of the notifications for meetings and a way to read a singer's name.

The `setup-zoom-websockets` skill in the partner-built Zoom plugin for Claude lists seven common meeting events. `meeting.created` means a meeting was scheduled, `meeting.updated` means its settings changed, and `meeting.deleted` means it was deleted. `meeting.started` and `meeting.ended` mark its beginning and end, while `meeting.participant_joined` and `meeting.participant_left` report participants coming and going. For arrivals, the skill's code reads the name from `event.payload.object.participant.user_name`:

```javascript
case 'meeting.participant_joined':
  console.log(`Participant joined: ${event.payload.object.participant.user_name}`);
  break;
```

The nephew selects the events he wants when he sets up the WebSocket subscription in his Zoom app.